A warehouse team runs an inventory agent on self-hosted Claude Managed Agents. One afternoon a faulty supplier feed starts sending wrong quantities, and the on-call engineer needs the agent to stand down. The existing runbook has her stop sessions one at a time while new ones keep arriving.

Since December 9, 2026, self-hosted Claude Managed Agents lets you pause an agent. A single request does two things: it interrupts the agent's running sessions, and it refuses new work until you unpause the agent. The engineer pauses the agent, repairs the feed, and then unpauses it so that it accepts work again.

A pause is not a guarantee that everything has stopped, because some work can continue during it. The runbook should include a check of the inventory system for changes made after the pause request.